**Two baselines in the opening pass**

A project that had no caching, tested it on one typical Claude API request shape through repeated cold and cached timings, and kept it now has a reference setup that includes caching. Those timings showed seconds only, so the eval still has to see the change. The first pass therefore includes one uncached baseline for comparison, a requirement that applies where the search itself switched caching on. A measured latency search calls this step settling caching first, since it precedes sweeping model, effort and thinking.